**Java, Managed Agents stream: how do I detect that a tool call needs my approval?**

Read `evaluatedPermission()` on the tool-use event. In the Anthropic Java SDK, a Claude Managed Agents call that has paused for your decision carries the value `ASK`. Wrap the constant in an `Optional` and compare with `.equals(...)`:

```java
import com.anthropic.models.beta.sessions.events.BetaManagedAgentsAgentEvaluatedPermission;
import java.util.Optional;

var ask = Optional.of(BetaManagedAgentsAgentEvaluatedPermission.ASK);

if (event.isAgentToolUse()) {
    var call = event.asAgentToolUse();
    if (call.evaluatedPermission().equals(ask)) {
        System.out.println("Needs a decision: " + call.name());
    }
}
```

The `event` is one item from `client.beta().sessions().events().streamStreaming(session.id())`. A match means you should send a tool confirmation event for `call.id()`. Calls pause like this under `always_ask`, or under `auto` with no determination.